Elias, a line cook, keeps a scattered note on his phone of things that help when thoughts of self-harm come up. When he needs it, the note is too disorganized to use.

The safety plan offered through Claude's crisis support resources gives that note a structure. It is a short, personal guide that helps him spot his own warning signs and then sets out what he can do: things that help him cope, people he can reach out to, and ways to make his surroundings safer. He can make one on the website of Koko, the nonprofit that provides the tool. The plan does not replace crisis support. If Elias is in crisis or thinking about hurting himself right now, he should contact a helpline at claude.findahelpline.com, or emergency services if he is in immediate danger.